The QuickDesign CLI skill describes how it should be maintained as QuickDesign's model lineup changes. When a new model arrives that fits better than the current default, a maintainer adds a card at `models/<slug>.md`, where the slug is the model's identifier, and copies the format from any existing card. If that model becomes the new universal default, two more places need updating: cardinal rule #0, which names the default video model (`seedance-2.0-r2v`), and the decision tree.